**Aren't Claude's safety checks finished before the first token arrives?**

My assumption was that once text starts streaming from the Claude API, the response has been approved and will run to completion. A teammate disagrees.

**Answer:** Your teammate is right. On Claude Platform, safety classifiers examine a response while it is streaming, and they can stop it for a possible policy violation. When that happens, the stream ends as a streaming refusal, and your app may already have displayed part of the text. That gives your stream handler two jobs: notice the refusal, and discard the partial text. In the Messages API, the signal is a `stop_reason` of `"refusal"` at the end of the stream. The behavior is always on.